A managing partner at a mid-sized firm already uses Claude for drafting and wonders whether it can also show her what changed between two contract versions and tell her about the firm's own clients. The Litera listing in the Claude marketplace, at claude.com/marketplace/plugins/litera, covers both needs. Its summary reads: "Compare documents with a legal-grade redline and search your firm's clients, matters, relationships, finances, and experience, all inside Claude." A redline is a marked-up comparison of document versions. To start, she opens the listing and selects Add to Claude. The connector is for current Litera customers, so her firm also needs a Litera Platform account, a tenant administrator who has enabled the connector and granted entitlements, and completed onboarding.